The header `managed-agents-2026-04-01` covers webhooks in Claude Managed Agents: it is the one beta header that the feature requires. Webhooks are in beta and notify a registered endpoint of major state changes, for example a session terminating or a memory store being archived. No second, webhook-specific beta header is listed, on either the Claude API or Claude Platform on AWS.